**Questions and answers on setup and user roles in nda-review**

These answers concern the nda-review skill of Anthropic's commercial-legal plugin, in the claude-for-legal repository. The skill triages inbound NDAs as GREEN (route to signature), YELLOW or RED, using a team playbook stored in the plugin's CLAUDE.md config.

**What does an NDA playbook usually check?**
The skill's examples are mutuality, term length, survival period, carveouts, governing law, restrictive covenants and fee-shifting.

**Can GREEN be issued on default positions?**
No. The practice profile needs an attorney-reviewed `## NDA triage positions` section first, and default or absent positions do not qualify. The rule exists because GREEN alone leads to signature with no lawyer review. As the skill reasons, GREEN on defaults would mean a non-lawyer set the positions that the next non-lawyer relies on.

**Does the user's role change the report?**
Yes. GREEN, YELLOW and RED reports all begin with the work-product header taken from `## Outputs` in the config, and which header applies depends on the role recorded in `## Who's using this`.

**What does a non-lawyer receive if no attorney has reviewed a GREEN NDA?**
Claude is told to write a 1-page summary to take to an attorney. It states the counterparty and whether the NDA is mutual or one-way, lists the playbook checks run and anything the playbook didn't cover, explains what could go wrong if it is signed as-is, and gives three things to ask.

**Where can that person find a lawyer?**
The skill suggests contacting the professional regulator for a referral service. In England & Wales that is the SRA or Bar Standards Board, in the US the state bar, and in Scotland, Northern Ireland, Ireland, Canada or Australia the Law Society. Users elsewhere contact their jurisdiction's equivalent.